**Q: Our plugin marketplace is a public repo on github.com, which I figured would be the easiest kind to sync. Will organization sync on our Team plan take it?**

No. On a Team or Enterprise plan, organization sync on claude.ai requires the marketplace repository to be private or internal when it's hosted on github.com or gitlab.com. The marketplace repository is the one containing `.claude-plugin/marketplace.json`, the file that lists your plugins.

The visibility rule covers that marketplace repository, not every plugin it lists. An individual plugin source can still be a public repository on github.com, gitlab.com, or bitbucket.org. Keeping the marketplace private doesn't shut members out either: they don't need access to the repository, because organization sync reads it through your organization's GitHub or GitLab connection.